Mateo is trying out resource subscriptions with the test servers from the MCP Inspector repository. With the legacy config he had a tool for changing a resource. After building the test servers, he starts the modern config from the repo root and cannot find that tool:

```bash
node test-servers/build/server-composable.js --config test-servers/configs/subscriptions-modern-http.json
```

Nothing went wrong with his build. The config `test-servers/configs/subscriptions-modern-http.json` omits `update_resource` on purpose, while its legacy counterpart has it. Modern here means the 2026-07-28 revision of MCP, whose connections are sessionless and per-request. A stateless modern handler is constructed for each request and cannot keep state between calls, so an update would land on a throwaway server instance and stay invisible to the next read. To use `update_resource`, Mateo runs the legacy subscriptions config instead.